Small jobs and huge jobs both reach a catalog-enrichment agent for a used-book marketplace: sometimes four titles to research, sometimes hundreds. The developer wants the inexpensive reader agent to do the reading either way, but has named it in only one place.

In Claude Managed Agents (beta), a `multiagent_20261001` block has two separate parts. The `subagents` part covers delegation in threads, each a context-isolated conversation. The `workflows` part covers workflow runs, which suit work with many pieces. Each part takes its own `predefined_agents` list and its own `inline_agents` setting, so list the worker's ID in both and disable inline agents in both. In the Python SDK, with `worker` created on `claude-haiku-5-5`:

```python
multiagent = {
    "type": "multiagent_20261001",
    "subagents": {"type": "enabled", "predefined_agents": [worker.id, {"type": "self"}],
                  "inline_agents": {"type": "disabled"}},
    "workflows": {"type": "enabled", "predefined_agents": [worker.id],
                  "inline_agents": {"type": "disabled"}},
}
```

Passed to `client.beta.agents.create` for the lead, this sends the reading to the cheaper worker in threads and in runs. The lead's `system` prompt should also say when to start a run.